**Claude apps gateway: startup when it is unreachable**

The Claude apps gateway is a self-hosted service that sits between developers' Claude Code clients and a model provider. A Claude Code session signed in to it through `/login` needs to reach it at launch. If the gateway is unreachable, the signed-in session exits at startup with an error.